Logs from a spreadsheet-modeling assistant show `model_binding_mismatch`, and the developer spends an afternoon hunting for code that altered the chat history. No such code exists. Under preserved thinking on the Claude API, each `thinking` block's `signature` records the model that produced it. On replay, the API first runs the model check, asking whether the current model can read blocks from that producer, and only then runs the prefix check for edits.

`model_binding_mismatch` belongs to the model check. It means the conversation reached a model that cannot read its earlier thinking, as happens with a downgrade, a route to a cheaper model or a fallback. That is why it arrives with no `pattern` value and no header. The developer should record it as reasoning lost by routing and look at which model served the turn, since the `messages` array is intact.